An engineer's departure can cut off a team's shared service from the Claude API if the service uses a key linked to that engineer. Such a key, a personal key, carries the engineer's identity and roles, and it ends when they leave the organization or are removed from it. The Developer API key type meant for shared or unattended work acts as a service account instead and stops when that account is archived. It is the service account key.